"Extra inputs are not permitted," preceded by `block_binding:`, ends the 400 `invalid_request_error` message that the Claude API returns when a request includes `thinking.block_binding` but lacks the `thinking-binding-controls-2026-08-01` beta header:

```text
block_binding: Extra inputs are not permitted
```

The available fixes are to add that beta header, to turn thinking on, or to remove the `block_binding` field from the request.